**The `@AGENTS.md` import in Claude Code**

An `@AGENTS.md` import is a line in a `CLAUDE.md` file that brings the neighboring `AGENTS.md` into Claude Code's project instructions. It lets `AGENTS.md` stay the single instruction file that all your coding tools share, even when Claude isn't reading that file directly.

```markdown
@AGENTS.md
```

Put this line in a `CLAUDE.md` located beside `AGENTS.md`. The import fits three cases: the project also has a `CLAUDE.md`, the **Project instructions** setting in `/config` is `claude-md`, or the session is one that can't load `AGENTS.md`.